Before every release, mobile developer Priya spends an afternoon tapping through her app in a phone simulator, hunting for confusing screens. She would like a second pair of eyes that can actually press the buttons.

Computer use in Claude Cowork suits this work, because it lets Claude handle the apps and files on her machine. Once she enables it and approves access to the simulator, Claude can open it, interact with the app she developed, and find UX issues. The same feature can pull a competitive analysis together from local files and connected tools and compile it into a formatted report. It can also navigate apps that have no connector, such as an internal dashboard or a specialized tool her team uses. Computer use is in beta for Pro, Max, and Ultra plans in the Claude Desktop app for macOS and Windows.